Scripting everything is the habit at a car-wash chain whose membership assistant runs on Claude. The developer now needs the payload that tells Anthropic which Idira trust domain issues the assistant's tokens.

In Workload Identity Federation, that record is the federation issuer. For Idira Secure Workload Access (SWA), Idira's SPIFFE implementation, register the trust domain's issuer URL in `discovery` mode by setting `jwks.type`:

```json
{
  "name": "swa-prod",
  "issuer_url": "https://acme.secretsmgr.cyberark.cloud/api/swa/trust-domains/prod.example.com",
  "jwks": { "type": "discovery" }
}
```

Swap `acme` for your tenant subdomain and `prod.example.com` for your trust domain name. The `issuer_url` value has no `/.well-known/openid-configuration` suffix. These values apply whether they are sent to the Admin API or typed into the **Connect workload** wizard in the Claude Console.